**Q: I want an elliptic-curve P-384 key for my MCP Registry TXT record. Which curve name does OpenSSL want, and what encoding goes in the record?**

The curve is `secp384r1`, and the record carries the compressed public key in base64 with the key type `k=ecdsap384`. For DNS authentication to the official MCP Registry (in preview), run this in your server project directory:

```bash
MY_DOMAIN="example.com"

openssl genpkey -algorithm EC -pkeyopt ec_paramgen_curve:secp384r1 -out key.pem

PUBLIC_KEY="$(openssl ec -in key.pem -text -noout -conv_form compressed | grep -A4 "pub:" | tail -n +2 | tr -d ' :\n' | xxd -r -p | base64)"
echo "${MY_DOMAIN}. IN TXT \"v=MCPv1; k=ecdsap384; p=${PUBLIC_KEY}\""
```

The last line prints the TXT record, which belongs on your domain apex and not under a selector. This ECDSA P-384 codepath also works on the LibreSSL `openssl` that macOS ships by default.